**The `anthropic_beta_deployment` resource: what a deployment binds together**

The Anthropic Terraform provider, which is in public beta, manages an Anthropic organization and its Claude Managed Agents resources as code. Its `anthropic_beta_deployment` resource manages a deployment. A deployment is a configured instance of an agent, and it binds that agent to everything needed to run it autonomously: an environment, credentials, initial events and, optionally, a schedule.

Four arguments are required. The `agent` argument names the agent to deploy through an `agent` object that holds the agent's `id` and an optional `version`. That agent must exist and must not be archived. The `name` argument gives the deployment a human-readable name. The `environment_id` argument holds the ID of the environment, which defines the container configuration for sessions created from the deployment. The `initial_events` argument lists the events that each session receives immediately after it is created. The list needs at least 1 event and holds no more than 50.

Several optional arguments supply the rest of what a session works with. Through `resources`, items such as repositories or files are mounted into each session's container, up to 500 of them. Credentials come through `vault_ids`, a list of up to 50 IDs of vaults, which hold stored credentials that the agent can use during sessions created from the deployment. Two further arguments describe the deployment itself: `description` says what it does, and `metadata` carries arbitrary key-value data, limited to 16 pairs with keys of up to 64 characters and values of up to 512 characters.